A model switch, meaning a change to the `model` field partway through a Claude API conversation, is not permission to re-render `system` or `tools` under preserved thinking. If the re-rendered text persists into later requests on the model that minted the `thinking` blocks, the prefix check for unchanged history fails, and a fixed prompt per model can fail it too. Only three declared boundaries exist: a new conversation, a user-invoked reset, and a request after compaction that sends no thinking blocks.